**Q: Could someone show a full Python example of a research agent in Claude Managed Agents that can search the web and works at high effort?**

Call `client.beta.agents.create` with `effort` inside `model` and the web tools listed in the configs of the `agent_toolset_20260401` toolset. This example builds a researcher for science standards:

```python
import anthropic

client = anthropic.Anthropic()
MODEL = "claude-sonnet-5-5"
RESEARCHER_SYSTEM = "You research US middle school science standards."

standards_researcher = client.beta.agents.create(
    name="standards_researcher",
    description="Finds the NGSS standards and documented misconceptions for a science topic.",
    model={"id": MODEL, "effort": "high"},
    system=RESEARCHER_SYSTEM,
    tools=[
        {
            "type": "agent_toolset_20260401",
            "configs": [{"name": "web_search"}, {"name": "web_fetch"}],
        }
    ],
    betas=["managed-agents-2026-04-01"],
)
```

High effort suits this role because the agent has to weigh which standards fit a unit. Managed Agents is in beta, and `model.effort` needs `anthropic>=0.118.0` in the Python SDK.